**People keep saying "organization" when we talk about our Claude for Government setup. I assumed it just meant our agency. Does it mean something specific?**

It does. In Claude for Government, your agency's overall deployment is called the tenant, and an organization is a unit inside it: a group of users who share a pool of seats and a set of policies, with its own spend caps. Every organization has its own owners, its own members, its own seat assignments, and its own configuration. The two can line up if your agency chooses to run as a single organization, but an agency can also create several, such as one per bureau, office, or program.